**Q: I need to create Zoom meetings from code, keep up with what happens to them, and eventually do this at large volume. Which guides should I read?**

The `zoom-general` skill in the partner-built Zoom plugin of anthropics/knowledge-work-plugins indexes five guides for meeting management. "Meeting Automation" covers creating, updating, and managing meetings programmatically, and "User and Meeting Creation" provisions users and schedules meetings in one flow.

To track changes, "Meeting Details with Events" combines REST retrieval with webhook event streams, and "Retrieve Meeting and Subscribe Events" joins a REST meeting fetch with event subscriptions. For scale, "High-Volume Meeting Platform" (`use-cases/high-volume-meeting-platform.md`) builds distributed meeting creation and event processing with concrete fallback patterns.